# Worked example: from data room to closing checklist

Suppose an in-house M&A lawyer has a folder of contracts from a virtual data room (VDR) and needs a disclosure schedule and a view of what stands between the deal and closing. The lawyer uses the M&A module of the Corporate Counsel Plugin (`corporate-legal`) from Anthropic's claude-for-legal repository, running four commands:

```
/corporate-legal:diligence-issue-extraction [folder]
/corporate-legal:tabular-review
/corporate-legal:material-contract-schedule
/corporate-legal:closing-checklist
```

With the folder supplied in place of `[folder]`, the first command reads the VDR documents and returns issues sorted by category, written in the house format.

The second reviews the contracts against a typed column schema. Each contract takes one row and each data point one column, and every cell carries a citation to where its content was found. The lawyer can take the table as `.xlsx`, `.csv` or markdown.

That table feeds the third command, which builds the material contracts disclosure schedule from diligence findings according to the purchase agreement's definition.

The fourth shows the blocking items and the critical path. Because the checklist ingests from diligence and schedule builds, it updates itself as the earlier work changes.

While reviewing, the lawyer relies on three guardrails that the plugin's README describes. Citation tags distinguish what came from a research tool from what needs checking. Privilege markers err on the conservative side so that nothing is waived by accident. Filing, sending or executing anything waits for explicit confirmation.